A developer building a build-script repair agent gives Claude three abilities: editing files in a repository, running terminal commands, and jotting notes for itself. Before trying to cut repeated processing of the same tool list, she plans a separate caching strategy for each ability.

She doesn't need three strategies. On the Claude API these abilities are the text editor, bash and memory tools. All three are standard client tools, and none has a special interaction with prompt caching, the feature that lets requests read an unchanged prefix from cache instead of reprocessing it.

The ordinary rule covers them. Add this field to whichever tool comes last in the `tools` array:

```json
"cache_control": { "type": "ephemeral" }
```

That caches every definition from the first tool through the marked one. The usual caution also applies: modifying a tool definition invalidates the tools, system and messages caches together.